Issuer setup prepares a self-hosted Claude Managed Agents server to sign agent identity tokens, the short-lived JWTs that name each agent. It runs in this order:

1. Choose the issuer URL.
2. Create the signing key.
3. Publish the public keys.
4. Give the server the key.
5. Change the settings file.
6. Restart the server.

Steps 2 and 3 carry a warning. Repeating them can overwrite your key and publish another, and the MCP servers or gateways that verify tokens then refuse your servers' tokens.